# Design Note: How Provider Compatibility Shapes MCP Sampling's Tool Rules

Sampling in the Model Context Protocol (MCP) lets a server ask a client for a language model completion, optionally with tools. As of protocol version `2026-07-28` the feature is deprecated, so new implementations SHOULD NOT adopt it and existing ones SHOULD migrate to integrating directly with LLM provider APIs. Several of its rules relate to how those providers work.

**Results stand alone.** OpenAI's API places tool results in a "tool" role, and Gemini's places them in a "function" role. To remain compatible with APIs that have such dedicated roles, MCP sampling forbids combining `tool_result` blocks with text, image or audio blocks in one message.

**Parallel calls are allowed.** A model can ask for several tool calls in one turn by returning an array of `ToolUseContent` blocks. Support exists in the major provider APIs. It is native for Claude (parallel tool use) and for Gemini (parallel function calls). OpenAI supports parallel tool calls as well and lets callers disable them with `parallel_tool_calls: false`.

**Every call gets an answer.** Each tool use must be matched by a tool result in the user message that directly follows. This has three effects: the conversation never continues with a tool use left open, provider APIs can process multiple tool uses concurrently and fetch the results in parallel, and the request-response pattern stays consistent.

**The off switch stays outside the core.** Disabling parallel tool use is not part of the core MCP specification. Where an implementation wraps a provider that supports disabling it, the implementation MAY offer that as an extension.